Before boarding a long flight, a freelance backend developer wants to kick off a lengthy refactor that needs little supervision. His usual trick, leaving the laptop awake on a desk overnight, won't work when the laptop is going in his bag. Claude Code on the web handles this. He opens claude.ai/code in his browser and starts a cloud session, which is a Claude Code session that runs in the cloud, on Anthropic-managed infrastructure by default. The session keeps running after he disconnects, so closing the browser and going offline doesn't stop the work. The web surface uses the same underlying engine as the other Claude Code platforms, and it is best for long-running tasks that don't need much steering or that should continue while he is offline.